**`/plugin` and `claude plugin list`: the missing-dependencies note**

In Claude Code, both the `/plugin` panel in a session and the `claude plugin list` shell command flag plugins whose Node.js packages are missing. A note appears on a plugin that is enabled and whose cached copy meets three conditions: it has a lockfile, its `package.json` lists runtime dependencies, and it has no `node_modules` directory. The note distinguishes two situations: the automatic dependency install didn't finish, or the install can't run for this plugin.